**Q: I tend to work in long bursts, sometimes a whole Saturday straight. Will Claude Ultra cut me off with a five-hour limit?**

That depends on whether your Ultra account is verified. Verified Claude Ultra accounts have no five-hour limit, so you can work at your own pace within your weekly limit, including in long single-day stretches. An Ultra account that isn't verified yet is under a temporary limit until verification happens. Anthropic handles verification automatically, using factors like account and payment history, and lifts the temporary limit once it's complete. Even when verified, your Saturday session draws on the weekly usage limit that applies across all models, and Fable has its own separate weekly limit.